Kwame teaches an evening programming class. A student's project has one tool that fetches forecasts from an outside weather service and another that converts units using nothing but arithmetic. The student asks how a client could tell which tool reaches the outside world.

Kwame points to `openWorldHint`, an MCP tool annotation. The mcp-builder skill, part of the anthropics/skills repository, defines it in its best practices reference as a boolean meaning "Tool interacts with external entities", with a default of true.

The forecast tool matches that default. The unit converter deals with no external entities, so the student sets `openWorldHint` to false for it. Kwame adds the caveat that comes with all annotations: they help clients understand a tool's behavior, but they are hints and not security guarantees, and clients should not make security-critical decisions based solely on them.